**Text editor, bash and memory: a shared caching status**

The text editor, bash and memory tools are standard client tools on the Claude API. None of them interacts with prompt caching in a special way, so only the general rules for tool definitions apply. To cache a `tools` array that contains them, place `cache_control: {"type": "ephemeral"}` on the last tool, which caches every definition from the first tool through that breakpoint. Modifying any tool definition still invalidates the entire cache: tools, system and messages.